Wanting a tidier view, the administrator of a recipe-recommendation product is about to clear a batch of flagged sessions. He assumes that this only hides them on his own screen and that he can bring them back when a colleague asks.

Neither assumption holds for risk detection in self-hosted Claude Managed Agents. **Dismiss session** removes the flag for everyone in the workspace, and a dismissal can't be undone. The flag returns only if a later review flags the session again. A dismissed session also isn't emailed and doesn't count toward automatic pause, the option that lets risk detection pause an agent.

The action is limited to the `admin` role, so colleagues with `developer` or `user` can't dismiss sessions. If teammates still need to examine a flagged session, he should wait until they have finished before dismissing it.